**Blocking `PreCompact` and `Elicitation` on a slow callback**

When a hook callback in the Claude Agent SDK runs past its time limit, the hook timeout rules decide what happens next. You can make such a timeout block the `PreCompact` and `Elicitation` events as well. The matcher setting that does this is `onFailure: "block"` in the TypeScript Agent SDK, from v0.3.317, and `on_failure="block"` in the Python Agent SDK, from v0.2.177.